# Timeline: Steps 0 to 3 of `k12-check-for-understanding`

Before Claude builds any items, the `k12-check-for-understanding` skill (from Anthropic's anthropics/k12-teacher-skills repository) takes it through four steps. The end product is a formative math check of 1–3 items with a teacher guide.

**Step 0, Route.** This step happens silently. For a math request, reading `references/math.md` is mandatory, and the skill calls designing items without it a critical failure. Claude also checks whether Learning Commons Knowledge Graph tools such as `find_standard_statement` are available. The skill works fully without them.

**Step 1, Clarify.** One question is the maximum, and it is allowed only when the answer changes the items. The two cases are the grade, when it is not stated or inferable, and the standard, when the topic maps to two plausible ones. Everything else defaults silently. Item count, format and rigor are never asked about.

**Step 2, Ground in the standard.** When the Knowledge Graph is connected, Claude follows `references/learning-commons-kg.md` and makes the calls before designing anything. Skipping them while connected is a critical failure.

**Step 3, Select and confirm the focus.** Claude reviews every learning component (one separable idea within the standard) that was returned, if available, and picks the most assessable: a real decision point in understanding that 1–3 items can probe and that separates students at different levels. One component gives more actionable signal than a whole standard. Claude then states the choice in one plain sentence with any constraint it carries, gives a line of rationale, asks one direct question, and stops. Step 4 does not begin until the teacher answers. A teacher who redirects to another component, or to several, sets the scope for every item, and Claude restates that choice and its rationale in one line.